**Anthropic turned down a name change on our live Linked billing app. If I switch the name back myself, does that get us re-reviewed?**

It won't. Once a Linked billing app (Claude Platform OAuth, beta) isn't approved, editing it doesn't start a new review, and you can't publish it again yourself. The way to ask for another review is to contact Anthropic support.

The rejection also doesn't undo anything. The change that you saved stays in effect, so the new name remains, and the app's status in the Claude Console reads **Not approved**. New connections stay limited to the people on your **Test users** list. Customers who were already linked stay linked, and the requests that you bill to them keep working.